A security review at a pharmacy-delivery startup turns up one finding: the job that collects Claude spending figures holds a permanent admin secret, and anyone who copies it can keep using it. The developer would prefer that the job store no lasting secret at all.

The company has a Claude Console organization, so Workload Identity Federation is open to it. The developer creates a Workload Identity Federation rule with the `org:admin` scope and uses it in place of an Admin API key. The job then receives short-lived tokens and calls the Usage and Cost Analytics API (in beta), which reports historical token usage and cost for the organization. No long-lived key exists to leak.

A direct HTTP request sends such a token in an `authorization: Bearer` header where `x-api-key` would otherwise go. This option is for Console organizations; Claude Enterprise organizations use a `read:analytics` key.